# Required and Optional Charts Compared

Task 4 of the initiating-coverage skill, in the equity-research plugin of Anthropic's financial-services repository, draws on two chart lists that carry different obligations.

| | Required charts | Optional charts |
|---|---|---|
| Step | Mandatory ones first, the remainder in Step 4 | Step 4B |
| Number | 25 | 1-10 added |
| Running total | 25 | 26-35 |
| Stated role | Each has a specific purpose in Task 5 | Visual storytelling, and help toward Task 5's target of "1 chart per 200-300 words" |

The required list is sorted by report area: Investment Summary, Financial Performance, Company 101, Competitive & Market, Scenario Analysis and Valuation. Claude is told to create all of them. Company 101 holds seven:

- chart_05 Company Overview/Timeline
- chart_06 Key Milestones Timeline
- chart_07 Organizational Structure
- chart_08 Product Portfolio Overview
- chart_09 Customer Segmentation
- chart_15 Market Size Evolution (TAM, the total addressable market)
- chart_16 Competitive Positioning Matrix

The optional list is one pool of ten charts without group headings. Nine are numbered consecutively from chart_19 to chart_27: Customer Acquisition Trends (19), Unit Economics Evolution (20), Product Roadmap Timeline (21), Geographic Expansion Map (22), R&D Investment Trends (23), Sales & Marketing Efficiency (24), Working Capital Trends (25), Debt Maturity Schedule (26) and Ownership Structure (27). The tenth is chart_35, Analyst Price Target Distribution.

Some similar-sounding titles fall on opposite sides of the line. Organizational Structure (chart_07) is required, while Ownership Structure (chart_27) is optional. Product Portfolio Overview (chart_08) and Customer Segmentation (chart_09) must be produced, whereas Product Roadmap Timeline (chart_21) and Customer Acquisition Trends (chart_19) may be left out.